**Q: Why does Claude show up under different names in our Slack channel? Sometimes it's just "Claude" and sometimes there's text in brackets after it. Did we install two bots?**

Both names belong to Claude Tag, and the display name tells you which kind of work produced the reply. A message from plain **Claude** comes from its ambient presence in the channel, which includes replies it posts without being tagged. A message from **Claude** followed by a short task description in square brackets, such as `Claude [debugging a failing deploy]`, comes from a working session. That is the session Claude starts in a thread when a request needs investigation, tools, or a longer exchange. The bracketed description changes with every task, so another thread might show `Claude [summarizing customer feedback]`.